The deepest discount and the lowest dollar price for cached input belong to different Claude models. Of the models with reduced read rates, Claude Sonnet 5.6 and Claude Sonnet 5.5 charge the least in dollars, $0.10 per million tokens, which is 0.05× their base input price. Claude Opus 5.6 and Claude Opus 5.5 share that 0.05× ratio at $0.20. The steepest ratio is 0.025×, on Claude Fable 5.2 and Claude Mythos 5.2 ($0.20) and on Claude Fable 5.1 and Claude Mythos 5.1 ($0.25). Other models sit near 0.1×. All of these are prompt cache read prices.